**Our per-user token leaderboard keeps showing deleted accounts. Can I hide them, and can I still stop paging once a page comes back short?**

You can hide them, but don't treat a short page as the end. On the legacy Claude Enterprise endpoint `GET /v1/organizations/analytics/user_usage_report`, setting `exclude_deleted_users=true` omits rows for users marked `deleted: true`. The default is false, which is why those accounts show up now.

With the option on, a page may contain fewer than `limit` rows. Paginate as usual: check `has_more`, and pass the response's `next_page` value as the `page` parameter of the next request.

```
GET /v1/organizations/analytics/user_usage_report?starting_at=2026-03-01T00:00:00Z&exclude_deleted_users=true
```